`AnthropicOkHttpClient` and `AnthropicClient`, the two client types in the Claude API Java SDK, live under the import prefixes `com.anthropic.client` and `com.anthropic.client.okhttp`. The SDK organizes its types by package, and these two prefixes are the ones set aside for clients. Request and response types are kept elsewhere, under `com.anthropic.models`.

```java
import com.anthropic.client.*;
import com.anthropic.client.okhttp.*;
```

With both lines in place, a Java file can refer to either client type by its simple name.